**Use cases of Cost Basis Stack Per Wallet in TRES Finance**

Cost Basis Stack Per Wallet, the TRES Finance report that shows individual tax lots, has six use cases in the catalog of the tres-report-advisor skill, which ships in the TRES Finance plugin for Claude Code. They are tax-loss harvesting, done by finding lots with negative unrealized gains; FIFO/LIFO (first-in-first-out or last-in-first-out) verification; impairment testing under ASC 350; fair value reporting under ASU 2023-08; IFRS work under IAS 38; and lot-level audit.